Coordinates in the beta computer toolset (`computer_toolset_20260801`) of the Anthropic Python SDK are always pixels of the full screenshot. A coordinate sent by the model refers neither to the display nor to a `zoom` image. This puts three duties on your driver, a subclass of `BetaAbstractComputerToolset20260801`: scale incoming coordinates to display pixels, report `cursor_position` in screenshot pixels rounded to `int`, and keep the capture size fixed for the whole session.